Asana built AI Teammates, which Anthropic describes as collaborative AI agents that work alongside humans inside Asana projects. They take on tasks and draft deliverables. According to Anthropic's April 8, 2026 announcement of Claude Managed Agents, the Asana team used Managed Agents to add advanced features dramatically faster than it would have been able to otherwise.